**I switched to `claude-opus-5-5` and `thinking: {"type": "disabled"}` returns a 400. I figured I had to turn it on explicitly, but `"enabled"` fails too. What am I supposed to send?**

Send no `thinking` field at all. Claude Opus 5.5 has always-on adaptive thinking, so thinking can't be switched off, and both of the forms you tried are rejected with a 400 error:

```
thinking: {"type": "disabled"}       // 400 on Claude Opus 5.5
thinking: {"type": "enabled", ...}   // 400 on Claude Opus 5.5
```

Delete the field from the request, and use the effort parameter to control how deeply the model thinks. If your code builds requests for several models through a shared helper, make sure that it leaves `thinking` out when the model is `claude-opus-5-5`.